**Q: I saw a demo in Anthropic's claude-code-playground repo and now I have a dozen ideas for extending it. Since they don't take outside changes, what am I supposed to do with them?**

Put them in a repository of your own. The CONTRIBUTING.md of anthropics/claude-code-playground, the collection of Claude Code setups, skills and demos from the Anthropic DevRel team, addresses this case directly: "If something here inspired you, the best thing to do is build on it in your own repository." That advice follows from the project's current policy. The playground is not accepting outside contributions yet, and pull requests from outside Anthropic may be closed without review, so your extensions are better developed where you control them.